**A citation says document 2. Is that my second file?**

*I sent Claude a recipe book, a nutrition guide and a shopping list, in that order, with citations on. One citation refers to document 2. Nutrition guide, right?*

It's the shopping list. Every citation from the Claude API includes a document index that identifies its source, and the index is 0-indexed over the list of all documents in your original request. The recipe book is 0, the nutrition guide is 1 and the shopping list is 2. The count covers all document content blocks in the request, spanning all messages, so it doesn't restart when a later message adds another document.